# Four mistaken beliefs about MCP tunnels on Claude Platform

MCP tunnels on Claude Platform are managed through the Tunnels REST API. The four assumptions below are easy to make, and each one is wrong.

**"Anyone on Claude Platform can start creating tunnels today."** MCP tunnels are in research preview, and access must be requested at https://claude.com/form/mcp-tunnels before trying them. The API at `/v1/tunnels` handles creating, listing and archiving tunnels, registering CA certificates, and revealing or rotating the tunnel token.

**"Tunnel management is administrative work, so an Admin API key will do."** No MCP tunnels endpoint accepts Admin API keys. The caller needs an access token obtained through Workload Identity Federation (WIF). That token must carry the `workspace:manage_tunnels` scope, and it travels in the header `Authorization: Bearer <token>`.

**"Scripts that call `/v1/organizations/tunnels` are already broken."** That earlier Admin API surface is deprecated, but it continues to work during a migration window. Moving off it means three edits:

1. Change the path from `/v1/organizations/tunnels` to `/v1/tunnels`.
2. Replace the beta header `mcp-tunnels-2026-05-19` with `mcp-tunnels-2026-06-22`.
3. Swap the WIF token scope `org:manage_tunnels` for `workspace:manage_tunnels`.

**"We need our own certificate authority before we can run a tunnel."** The tunnel's setup component generates compliant certificates automatically. It produces an ECDSA P-256 CA valid for 5 years, and an RSA 4096-bit server certificate with a wildcard Subject Alternative Name (SAN) and 90-day validity. The detailed certificate requirements apply only to teams that issue certificates through their own public key infrastructure (PKI).